Testing a microphone and a speaker takes one call in the Diagnostic Page Pattern example from the Zoom plugin's probe-sdk skill. The argument order is microphone, then speaker, then the number 5000, where `micId` and `speakerId` are the device IDs chosen earlier:

```javascript
const audioResult = await prober.diagnoseAudio(
  { audio: { deviceId: micId }, video: false },
  { audio: { deviceId: speakerId }, video: false },
  5000
);
```

The awaited outcome is stored as `audioResult`. The method doing this work on the Zoom Probe SDK's `Prober` instance is `diagnoseAudio`.